One `generated_files` array in a Claude Enterprise chat message can mix IDs that look different, such as `claude_gen_file_01TbR8wAcCeFhJkLnPqStUvX` and `claude_file_01Qm7RzKdTgWnYbVx3HcLpE5`. No sorting by prefix is needed to retrieve them from the Compliance API. Either ID can go to `/v1/compliance/apps/chats/generated-files/{id}/content`, whereas IDs taken from `files` use `/v1/compliance/apps/chats/files/{id}/content`. The `generated-files` path is Download a Claude-generated file, and its metadata counterpart, Get generated-file metadata, takes every ID from that array too.